**Plugin eval case**

A case, in a Claude Code plugin eval suite, is a directory under the plugin's eval directory (`evals/`) that holds a `prompt.md`, a `case.yaml`, or both. It is the unit that `claude plugin eval` runs and scores. The cases generated by `claude plugin eval init` are plain files, so you can open them, change them, and add to them. Plugin evals require Claude Code v2.1.269 or later.